An organization that hosts its own Claude Tag environment may find that a Bundle's allow and block rules have no effect on traffic. The thing to verify is how sessions in that environment send their requests. Those rules, known as domain entries in the beta Claude Tag API for Claude Enterprise organizations only, operate on a self-hosted environment solely when its session requests are routed through an Agent Proxy, which can be a proxy the organization runs.